Microsoft Foundry provides access to Claude on Microsoft Azure and is one of the Anthropic-operated cloud platforms. Messages and Token Counting requests sent through it can reach 32 MB, compared with 128 MB for those endpoints on the first-party Claude API. The documentation for the platform, titled Claude in Microsoft Foundry, is where to check feature availability, and the platform's documentation also gives the current request size value.